# Study notes: who triggers which Compliance API activity

Many activity types returned by `GET /v1/compliance/activities` are defined partly by who performs the action. Sorting them this way helps when choosing values for the `activity_types[]` filter.

**Admins**
- `ghe_configuration_created`, `ghe_configuration_updated` and `ghe_configuration_deleted` record an admin managing a GHE configuration.
- `gitlab_configuration_created` records an organization admin creating a self-managed GitLab configuration, which is used for syncing plugin marketplaces. `gitlab_configuration_deleted` records an organization admin deleting one.
- `group_list_viewed` and `group_member_list_viewed` log an admin viewing the list of RBAC (role-based access control) groups or the members of one such group.

**Users and members**
- `ghe_user_connected` and `ghe_user_disconnected` come from a user connecting to or disconnecting from a GHE instance.
- `end_user_invite_requested` comes from a non-admin member who asks for a new member to be invited to the organization.

**Either of two origins**
- `group_created` and `group_deleted` result from an RBAC admin or from SCIM provisioning.
- `desktop_extension_uploaded` and `desktop_extension_deleted` result from an admin acting globally or an org owner acting within the organization's scope.

**Types described by the event alone**
- `ghe_webhook_signature_invalid` means that webhook signature validation failed.
- `group_member_added` means that one or more members were added to a group.
- `desktop_extension_version_uploaded` means that an existing org-owned desktop extension received a new version. It is separate from `desktop_extension_uploaded`, which covers uploading the extension.

The response `data` schema describes the additional fields that each type returns.